Every `POST` to the Claude Tag API is rejected for an organization with a restricted compliance configuration like zero data retention, and a request that merely clears a value is no exception. An organization using a customer-managed encryption key faces a narrower limit, where only some requests can be turned down. Both situations return status `403` with the code `compliance_configuration_restricted`, and the Anthropic account team can explain which changes remain possible. The API is a beta for Claude Enterprise organizations only.